A bike-share operator restored its agent server from a backup while undoing an upgrade. The rebalancing agents still run, yet the fleet tool's logs show their calls arriving under an old shared token, and some with no token.

This matches a known hazard in self-hosted Claude Managed Agents. The agents had been using workload authorization grants (WAG, in beta), where a `wag` credential in a vault has the server obtain an OAuth access token for each agent. A restore during a rollback can remove a `wag` credential. Sessions then call that credential's MCP server with another credential or with none.

The defense starts before the rollback: save the API's record of each active `wag` credential, using a caller that can read every vault, such as an `admin`. On a release with grants, compare against that record afterward and replace each missing or changed credential.